Union types in Anthropic Go SDK responses, used for values that can take one of several shapes, are flattened: one struct carries every possible field from each object variant. Reading `animal.Owner.Address.ZipCode` directly on the illustrative `AnimalUnion` below works without converting to `Dog` or `Cat`. If a union also contains primitive values, they sit beside these properties in fields prefixed with `Of` and tagged `json:"...,inline"`.

```go
type AnimalUnion struct {
	// From variants [Dog], [Cat]
	Owner Person `json:"owner"`
	// From variant [Dog]
	DogBreed string `json:"dog_breed"`
	// From variant [Cat]
	CatBreed string `json:"cat_breed"`
	// ...
}
```